**Why does Anthropic list checkpoint key fingerprints in its docs when the Compliance API already has a keys endpoint? Seems redundant.**

The two lists do different jobs. In the Access Transparency transparency log (beta), Anthropic signs checkpoints, the short statements that commit to every log entry so far. `GET /v1/compliance/transparency_log/keys` delivers the public keys through the API's serving path. The "Published key fingerprints" table in Anthropic's documentation sits outside the API, so the serving path cannot alter it, and it holds the fingerprint of every key that signs checkpoints.

Use the table to check a key you hold locally, whether you saved it from an earlier `GET /keys` response or your tooling pins it. A fingerprint is the SHA-256 of the key's DER `SubjectPublicKeyInfo`, written as 64 lowercase hex digits.